A researcher new to browser tasks in Claude Cowork wonders whether she must install an extension, and whether Claude will be roaming through her personal tabs. Her lab partner, who already uses Claude in Chrome, wonders whether his setup has changed.

Claude Cowork includes its own built-in browser. It needs no installation and is fully separate from the user's own browsing, and it is the default for people new to browser use, so she gets it automatically. For her partner, Claude in Chrome stays the default, and Claude keeps working in his browser, where he is already signed in. Both options remain available in Cowork, and either of them can switch at any time in Settings → Cowork → Preferred browser.